Every Friday, Olena updates a spreadsheet in which she estimates how much her tutoring startup has left to spend on the Claude API. She adds up purchases, subtracts guesses from the developers, and is never sure that the result is right.

The Claude Console already shows these numbers. Its Billing page, at platform.claude.com/spending/billing, displays an organization's available credit balance and its credit usage. Since Olena's startup pays with prepaid usage credits, she can read both figures there and drop the guesswork.

The page also serves organizations on monthly invoicing, which are billed in arrears under an arrangement made with Anthropic's Sales team. For them, the Billing page shows the charges for the current billing period, ahead of the invoice that arrives at the end of the calendar month.